The response field removals in API version `2026-10-21` affect Anthropic's Admin API (organization management under `/v1/organizations/*`) and the Claude Enterprise endpoints for RBAC and analytics. Newer SDK and `ant` CLI releases send this version by default. On it, several old fields, among them `roles`, `group_id`, `group_type`, `workspace_id` and `summaries`, are left out of the response, and no error reports the omission. Each one has a replacement, such as `role_ids` for `roles` or `data` for `summaries`, and code has to be changed to read that replacement.